Before proposing a new tool to the faculty, a clinic director wants to check which kinds of cases come with named interview question sets. The tool is Claude for Law School Clinics, the legal-clinic plugin in Anthropic's claude-for-legal GitHub repository. Its `/client-intake` skill uses intake templates, one file per practice area the clinic handles, and the README in the intake-templates folder lists four of them:

```
immigration.md
housing.md
family.md
consumer.md
```

These correspond to immigration, housing, family and consumer matters. Each file sets out the questions to ask, in order, with notes on sensitive handling. The director can compare the four names with the clinic's caseload, keeping in mind that the templates are populated at cold-start from the professor's intake forms, and that default question sets are used if no forms are provided.